The implementation timeline template in Anthropic's financial services guide to building autonomous AI agents has four phases, each with an expected outcome. Technical Foundation should yield secure infrastructure meeting compliance requirements. Pilot Development should yield a validated agent with documented performance metrics. Production Readiness ends with an approved agent in production with monitoring. Scaling and Optimization ends with multiple agents supporting business processes.